**Worked example: researching executive non-competes with the CoCounsel Legal plugin for Claude**

The CoCounsel Legal plugin gives CoCounsel Legal subscribers Westlaw Deep Research inside Claude. Its README offers three example requests, and together they show how one line of research can develop.

**Request 1: start the research.**
"Research how California courts have treated non-compete agreements for executive employees since 2020."

This is an ordinary sentence, which is the form the tool expects. It takes natural language and is not meant for Boolean search queries. The request names one jurisdiction, California, while a single research run can cover as many as three U.S. jurisdictions.

**Request 2: get the report later.**
"I asked you to research California non-competes earlier. Can you now retrieve the full report?"

A user can return to a CoCounsel Legal research conversation that has completed and retrieve its report at a later time.

**Request 3: extend the question.**
"Follow up on that research: how does Texas law differ on executive non-competes for the same period?"

Follow-up questions go in the same conversation, and the research does not have to be restarted. The phrases "that research" and "the same period" point back to the California request. With Texas added, the comparison involves two states, which is within the plugin's intended range. A comparison across more than three jurisdictions is listed among the uses that the plugin is not meant for.